A smart-home hub turns spoken wishes, such as dimming the lights at sunset, into YAML automation rules. To keep Claude from chatting, the developer wrote the first YAML line as the start of Claude's reply. On Claude Sonnet 4.6, that request fails.

The trick is a prefill, a partial assistant message on the last turn, and Claude 4.6 and later models and Claude Mythos Preview return a 400 error for it. The first replacement to try is simply asking for the structure:

```text
Reply with YAML only, using the keys trigger, condition, and action.
```

Newer models, such as Claude Sonnet 4.6, can reliably match complex schemas when told to, especially when the application retries a reply that does not fit. The Claude API also has the structured outputs feature, which is designed specifically to make Claude's responses follow a given schema.